**Version 2.0.0 as the minimum SDK for the Skills notebooks**

Version 2.0.0 is the lowest release of the Anthropic Python SDK that Anthropic's Jupyter notebooks on Claude Skills call for. To see which version an environment has, run `python -c "import anthropic; print(f'SDK Version: {anthropic.__version__}')"`. If the number is lower, `pip install "anthropic>=2.0.0"` brings it up to date, and the upgrade has to be followed by a restart of the Jupyter kernel. The requirement is stated in the CLAUDE.md of the Skills cookbook in anthropics/claude-cookbooks.